**Q: Smaller requests mean fewer tokens, so message threads should cut my token usage. Have I got that right?**

No, token usage stays the same. Message threads, the Messages API feature that Anthropic announced in public beta on November 2, 2026, does make each request smaller, because after the first request your agent sends only the new messages and the ID of the previous response. Claude, however, still reads the full conversation on every turn. What shrinks is the amount your client sends, not the amount Claude reads. The gain Anthropic describes is in latency: a shorter time to first token, meaning less wait before Claude starts responding.